**Briefing: the Bonusly plugin for Claude Code**

Bonusly is a plugin in the Claude plugin marketplace, the part of claude.com where plugins are listed. Its entry is at https://claude.com/marketplace/plugins/bonusly, and the listing describes it in one line: "Bonusly recognition, rewards, and reporting tools for Claude Code."

That line gives three pieces of information. The first is whose tools these are: they are Bonusly tools, and the plugin carries the same name. The second is what the tools cover, which the listing divides into three areas:

- recognition
- rewards
- reporting

The third is the product that the plugin is built for. The description names Claude Code, so the recognition, rewards, and reporting tools are offered for use there.

The marketplace entry also carries a label beside the description. Bonusly is marked "Anthropic verified" on its page.

| Item | Detail |
|---|---|
| Plugin name | Bonusly |
| Where it is listed | Claude plugin marketplace on claude.com |
| Label | Anthropic verified |
| Tool areas | Recognition, rewards, and reporting |
| Product named | Claude Code |